An operations manager at a regional food bank has been handed the keys to the organization's Claude account. Her director wants to know what happens to information that staff type in, and nobody has agreed on rules for use. Anthropic has an on-demand webinar built for her role: "Claude for Nonprofits: An Admin's Guide to Data Handling and AI Policy". It is addressed to the admin in charge of a nonprofit's Claude settings. The session sets out three aims for that person: to answer "how does Claude handle our data?" in writing, to put a one-page AI use policy in place, and to invite staff with confidence. The featured speaker is Maria Wang-Faulkner, Partner Success Manager, Beneficial Deployments at Anthropic. Because the webinar is on demand, the manager can watch it when her schedule allows.